# Decision guide: folder and network settings for Claude Desktop in Claude for Government

Administrators in Claude for Government shape what Claude can touch on a member's computer through settings under **Sessions and access** on the **Config** page. Pick by the goal.

**To limit which folders become projects:** use **Allowed workspace folders**. It decides which folders members can pick as a project folder in Claude Desktop. Left alone it is **Any folder**. It does not stop the shell commands Claude runs in a Code session from reading files elsewhere on the device.

**To keep Claude's file tools inside those folders:** turn on **Block reads outside workspace folders**. In Code sessions in Claude Desktop, the file tools then cannot read outside the session's project folder and the folders in **Allowed workspace folders**. It starts off and needs Claude Desktop 1.46388.1 or later. For shell commands, the effect differs by operating system.

**To reach a host that has only an IPv6 address:** turn on **IPv6 in the sandbox**. Sandboxed tools then use the computer's own IPv6 connection. The setting is off by default and works in Claude Desktop 1.52386.0 or later on macOS and Windows. It does not bypass **Allowed network hosts**, the list of hostnames tools may reach, so the host still has to be allowed there.

**To let tools reach every host:** choose **Allow all** in **Allowed network hosts**, which adds `*`. Look at the folder setting first. On macOS and Linux, `*` combined with **Allowed workspace folders** at **Any folder** means Claude Desktop does not turn on the sandbox for shell commands in Code sessions.